Some of the financial measures used to follow a portfolio company are compared with budget: revenue (in both $ and %), EBITDA and EBITDA margin, and capex. The remaining ones are cash balance and net debt, the leverage ratio, the interest coverage ratio and free cash flow. Together they are the financial KPIs, to be adapted to the company's sector, of the portfolio-monitoring skill in the anthropics/financial-services repository.